A logistics company is retiring its login provider, and Dana, an Owner of its Claude Enterprise organization, has to cut the tie between Claude and that system. The company also has a linked Claude Console organization. Her instinct is to go straight to the delete button.

Order matters when disconnecting single sign-on (SSO). Before deleting the connection, Dana should check two toggles in the Authentication section of the Organization and access page: "Require SSO for Claude" and "Require SSO for Console". Whichever of them is on must be turned off first. If she skips this, people can be blocked from signing in until the change takes effect.

With both toggles off, she can go on to "Manage SSO" and "Delete connection", an irreversible step that signs out everyone with an email address on the verified domains.